**Q: I've always assumed the Anthropic Python client has to be handed its key explicitly. The Cookbook's retrieval augmented generation notebook does that as well. Is the argument mandatory?**

It's optional once the key is in the `ANTHROPIC_API_KEY` environment variable. The Claude Cookbook guide "Retrieval augmented generation" (published July 2, 2024) builds its Claude client in Python like this:

```python
import os
import anthropic

client = anthropic.Anthropic(
    api_key=os.getenv("ANTHROPIC_API_KEY"),
)
```

That `api_key` line spells out the default behavior: the client takes its key from `ANTHROPIC_API_KEY` anyway. You can therefore drop the argument and write:

```python
client = anthropic.Anthropic()
```

Either form relies on the variable being set beforehand. The guide sets it one step earlier with `os.environ["ANTHROPIC_API_KEY"] = "ANTHROPIC KEY HERE"`, where the placeholder stands for your real key.